Mechanics at a chain of farm-equipment dealerships order parts through an assistant, and each mechanic has a personal login with the parts supplier. The product lead wants one assistant for the whole chain, placing every order under the login of whoever is using it.

Claude Managed Agents (beta, header `managed-agents-2026-04-01`) splits this across two resources. The `agent` resource stands for the product, and a `session` resource stands for one user's work with it. The logins go into vaults, where a vault is the collection of credentials associated with one end user.

Because the vault reference is a per-session parameter, the team defines the parts assistant once as an `agent`, creates a vault per mechanic, and references that mechanic's vault by ID when creating the session. Product management happens at the agent level, and user management happens at the session level.